A wedding photographer's Downloads folder holds years of contracts, invoices, and image files. He would like help sorting it but worries that something will be erased.

Claude Desktop, the Claude app for computers, lets him give Claude access to a folder so it can read, organize, and create files there. He can then ask, "Organize my Downloads folder by file type and date." Claude reaches local files only while Claude Desktop is open, so he leaves the app running.

By default, Claude asks before permanently deleting files in folders he has connected. That protection has two gaps he should know about. It doesn't cover computer use, in which Claude clicks, types, and navigates his screen to operate apps directly. It also doesn't cover the files a task keeps for itself, whether they sit in the cloud or on his computer.